Any OpenID Connect provider can vouch for the back end of a Linked billing (beta) app, even when it isn't one of the providers Claude Platform lists. The developer makes it a federation issuer, which can be done with **Register a new issuer** and then **Register** on the app's **Client authentication** tab in the Claude Console. Like an AWS, Google Cloud, or Kubernetes issuer, it then signs short-lived tokens that establish who the back end is. The mechanism behind this is Workload Identity Federation.